**I animate Claude's streamed thinking like a typewriter. Sometimes a whole paragraph lands at once, and sometimes a delta has no characters. Bug on my side?**

Neither is a bug. The Claude API's stream processes content in batches, so thinking text can arrive as large chunks between smaller ones. For a steady animation, buffer the text and pace it in your client.

As for the blank events, a `thinking_delta` whose `thinking` value is `""` can appear in a block that also carries text. It tells you nothing about whether the block as a whole is empty. Keep appending until `content_block_stop`, and only then decide whether the block had anything to show.